**What do I need for Claude Code's `web-fetch` subagent to be available, and does fetching break without it?**

There are two requirements: sign in with a claude.ai account, and run Claude Code v2.1.287 or later. A session that meets both can use `web-fetch`, the built-in subagent that reads web pages for Claude. Some setups still leave it off, for instance when you've disabled it or Claude Code doesn't fetch feature flags.

Fetching continues to work without it. Claude calls the WebFetch tool directly, and the page is read by the model Claude Code uses for background tasks.